A developer of a Claude-based event-booking assistant wants to test it on real customer messages. She has not yet looked at whether those logs may be copied into the repo, and she wants to know her choices if they can't be.

The `/claude-api build-eval` workflow checks production inputs for two problems: a retention policy that forces deletion, and PII (personally identifiable information) that can't sit in a repo. If either applies, it offers three options:

- **Store identifiers only.** The repo holds IDs, and the runner, the script that feeds inputs to the app, fetches real inputs at eval time. Nothing sensitive lands on disk.
- **Anonymize.** The app's owner pulls and anonymizes a sample personally.
- **Rewrite.** Each real input becomes a synthetic one that preserves shape and difficulty but replaces identifying content. The owner sees the rewrites before they are used.